**How do I get PubMed into Claude Code? I ran /mcp and don't see it.**

Claude Code picks up the PubMed connector from your Claude account, so the setup begins outside the terminal.

1. Connect PubMed in Claude first. Individual users go to Settings > Connectors, find "PubMed" and click "Connect".
2. Sign in to Claude Code with that same Claude account. Run `/login` if you need to switch accounts, then restart Claude Code.
3. Run `/mcp` and look for the connector in the claude.ai section of the list.

If PubMed still isn't listed, select "Show unused connectors" at the end of the claude.ai section.